**Troubleshooting: the preserved-thinking probe prints `NOT WIRED`**

*Context.* `drop_block_probe.py --self-test` is a Python check for Claude models with preserved thinking, for example Claude Sonnet 5.5. It replays a `thinking` block after editing the first user message, and the API's prefix check, which compares the replayed history with the history that produced the block, should drop that block.

*Symptom.* The script prints `NOT WIRED` and exits with status 1.

*Meaning.* The edited replay returned with no drop, so the prefix check did not run for that request. Stop here. Any break counts gathered afterwards would mean nothing.

*Causes to work through:*

- The model id is wrong.
- The platform lacks the binding controls.
- The beta header is missing. The probe itself always sends `thinking-binding-controls-2026-08-01`, and `--beta <value>` is only for additional betas that production uses.
- The field name is misspelled.
- A gateway or proxy on the way to the API removes the `anthropic-beta` header or the `block_binding` field.

That last cause is the reason to send the self-test along the path that production traffic takes. A run that bypasses the gateway cannot reveal what the gateway strips.

*The opposite symptom.* The self-test also replays the conversation with no edit. When that honest replay reports a dropped block, stop as well. Some component in the probe's path is already changing the history: a proxy, an SDK middleware or a serializer. Treat it as the first finding of the migration, and record both replay responses.